**For a top-10 list of our heaviest chat users, do I have to specify descending order myself?**

You don't. On the Claude API's beta List User Activity endpoint (Claude Enterprise, `read:analytics` key), `order` defaults to `desc` whenever `order_by` names a metric, which gives a top-N ranking.

```
GET /v1/organizations/analytics/users?date=2026-03-02&order_by=chat_metrics.message_count&limit=10
```

`order` takes `asc` or `desc`. For the endpoint's own sort column, `email_address`, the default is `asc`. The direction applies to the field in `order_by`, or to the default sort field when `order_by` is omitted. To see the lowest counts first, add `order=asc`. Sending `order` without `order_by` returns a 400 if the request also has `group_by[]`.